A machine learning engineer wants to repeat a published test on a newer model. Her plan is to swap the model name in the settings file and leave everything else alone. She asks whether that will be enough.

For the classification evaluation in Anthropic's claude-cookbooks repository, it will not be. The checked-in Promptfoo configuration, `promptfooconfig.yaml`, is the recorded temperature sweep on `claude-haiku-4-5`, meaning it varies the `temperature` sampling setting. According to the evaluation's README, current models reject a non-default `temperature`.

The README gives the fix: to re-run the evaluation on Claude Haiku 5.5, drop the `temperature` lines and compare models instead. The experiment therefore changes from a comparison across temperature values to a comparison across models. With the lines removed and her API keys set, she runs this from the `evaluation` directory:

```
npx promptfoo@latest eval
```